**Q: How does my loop know the agent has reached a decision? Parse the final text?**

The Claude Cookbook's Cost Optimization example uses terminal tools instead: tools whose call marks the end of a run and carries the verdict. Its claims agent, built on the Claude API in Python, has a system prompt that says to conclude every adjudication by calling exactly one of `approve_claim`, `deny_claim`, `route_to_supervisor` or `refer_to_siu`. A dict maps those four tool names to verdict labels:

```python
TERMINAL = {
    "approve_claim": "APPROVE",
    "deny_claim": "DENY",
    "route_to_supervisor": "SUPERVISOR",
    "refer_to_siu": "FRAUD",
}
```

The agent loop watches for a call to any name in `TERMINAL`. These four labels are the same ones used for the human-labeled expected verdicts in the guide's ten-claim eval set.